**`-j` / `--concurrency <n>` in `claude plugin eval`**

`--concurrency <n>`, short form `-j`, sets how many agent runs Claude Code's `claude plugin eval` command may execute at once while it tests a plugin. Valid values go from 1 to 8, and the default is `1`. Results stay in case order regardless of the setting. All the simultaneous runs draw on your account's one rate limit, so the option shortens wall-clock time but cannot raise throughput past that limit. The eval command itself requires Claude Code v2.1.269 or later.